**Timeline: selected changes to `browser_use_demo/tools/browser.py`**

`tools/browser.py` holds the browser tool of the browser-use-demo, the Playwright-based quickstart in the anthropics/claude-quickstarts GitHub repository. These entries from the demo's CHANGELOG.md trace how the file changed between September 2025 and September 2026.

**9/23/25: click emulation.** The methods that emulate clicks were developed while consulting Microsoft Playwright's source code during debugging, so that mouse interactions would be reliable.

**10/6/25: a missing attribute.** The `__init__` method had not been initializing `cdp_url`. The initialization was added to prevent an AttributeError in the cleanup method.

**10/14/25: screenshots after scrolling.** Both `_scroll` and `_scroll_to` were enhanced to return a screenshot once the scroll is done. A 0.5s stabilization delay comes before the capture so that the image shows the new viewport content. The change gave the model visual feedback after scroll actions and brought them in line with the behavior of the navigate action.

**1/18/26: a note on dimensions.** A clarifying comment was added in the `options` property. It explains that this implementation works with fixed 1920x1080 dimensions and empirical coordinate correction, and it points users to "Handle coordinate scaling" in the computer use documentation, which describes the recommended client-side downscaling approach.

**9/29/26: an SDK incompatibility.** The `find` action's `messages.create()` call lost its `temperature` argument, which the `anthropic` SDK no longer accepts in version 1.0 and later. Passing it raised a `TypeError`, but that error was swallowed, and the result was that `find` always fell back to plain text search.